**Q: Can someone show minimal Python for retrying a Claude refusal on another model with fallback credit?**

Wrap the call in a helper so that both requests match and both carry the beta. Fallback credit (Messages API, beta) discounts the retry when it includes the refusal's token.

```python
client = anthropic.Anthropic()
messages = [{"role": "user", "content": "How do I prevent buffer overflows in C?"}]


def send(model, messages, token=None):
    return client.beta.messages.create(
        model=model,
        max_tokens=1024,
        cache_control={"type": "ephemeral"},
        messages=messages,
        fallback_credit_token=token or anthropic.omit,
        betas=["fallback-credit-2026-07-01"],
    )


response = send("claude-opus-5-5", messages)
details = response.stop_details
if details and details.type == "refusal":
    response = send("claude-opus-4-8", messages, details.fallback_credit_token)
print(response.model)
```

The first call goes to `claude-opus-5-5` with no token, so `anthropic.omit` drops the parameter. When `stop_details` is present and its `type` is `"refusal"`, the same messages go to `claude-opus-4-8` with the token. Make that retry within 5 minutes.